An in-house lawyer has a meeting with the CFO and tax counsel about how to employ new staff abroad, and he needs precise questions to bring. The `international-expansion` skill in the employment-legal plugin of Anthropic's claude-for-legal repository drafts four.

The first asks, given the hires planned over 12 months, at what headcount entity setup becomes more cost-effective than an EOR (employer of record), accounting for EOR markup, setup costs and ongoing compliance burden. The second applies only when roles carry permanent establishment (PE) risk: do they create a taxable permanent establishment in the country, and if so, does that change the entity timeline? The third asks what transition risks employees already on the EOR face if the company converts to an entity later. The fourth asks who the preferred EOR provider is and whether its local compliance track record has been vetted.